**Q: One of our people is in two groups in Claude Enterprise. One group's custom role allows Memory and the other's doesn't. Does she get it or not?**

She gets it, provided Memory is enabled at the organization level and her role is set to "Custom." In Claude Enterprise, a member has a feature if any of their custom roles grants it, so the role that leaves Memory out doesn't cancel the role that includes it.

One more check remains after that. A feature granted at the role level is available unless the member has disabled it in their own settings. If she still doesn't have Memory, ask whether she turned it off herself. To withhold it, make sure none of her custom roles grant it.